Thirty dental clinics use a patient-scheduling assistant built on Claude, and the company behind it tracks each clinic's network address in an inventory database. When a clinic changes internet providers, its requests are blocked until an admin copies the new address into Claude's settings by hand.

The IP allowlist endpoints of the Claude Admin API, which are in beta, let the inventory system do that work. While the organization's IP allowlist is on, it blocks requests from a new address until someone adds that address. The company's own code can add it, remove ranges that are no longer used, or read the list for an audit. `GET /v1/organizations/ip_allowlist` reads the list and `POST /v1/organizations/ip_allowlist` replaces it.

There is only one list: the API changes the same one that appears on the settings page in the Claude Console or claude.ai.